A knitting-pattern community lists its Claude projects for the quarter: test a new prompt against thousands of sample questions, screen a large pile of member comments, find themes in years of pattern ratings, and write descriptions for every yarn in the shop. The developer wonders which ones can skip live calls.

All four can. They line up with the typical workloads of the Message Batches API, which processes Messages requests asynchronously at 50 percent lower cost:

- **Large-scale evaluations:** the thousands of test cases.
- **Content moderation:** the large volume of user-generated comments.
- **Data analysis:** insights or summaries from the ratings dataset.
- **Bulk content generation:** the yarn product descriptions. Article summaries belong to the same category.

What they share is bulk volume with no need for immediate results. The developer submits each as a batch, polls its status and retrieves the results when processing ends.